An "experimental" switch, off by default, guards one feature of a point-of-sale plugin for pottery studios: the assistant reasons between its stock lookups. The maintainer added the switch because installs reach Claude through different clouds and he was unsure of the feature's status on each.

Thinking across tool calls, the feature in Anthropic's inventory agent tutorial, where Claude thinks again after each tool result, has stable status. It is stable on each of these platforms:

- Microsoft Foundry
- Claude Models on Google Cloud, both Anthropic managed and Google managed
- Amazon Bedrock, and Amazon Bedrock (bedrock-runtime)
- Claude Platform on AWS
- the Claude API

For installs on these platforms with a supported model such as `claude-opus-5-6`, feature status gives no reason to keep the switch. The feature is also eligible for zero data retention (ZDR), with restrictions applying to Covered Models.